**True or false? A self-test on Claude model metadata**

**1. A published table of Claude models is the best place to confirm a model's current output limit.**
False. Such tables are cached snapshots. The Models API, the Claude API's metadata service, gives the live answer for context window, output limit and feature support.

**2. If you know the naming pattern, you can build a Claude model ID yourself.**
False. An incorrect ID makes the API return an error. Copy IDs exactly, use the alias wherever one is available, and query the Models API for the latest model information.

**3. A model whose `capabilities.thinking.supported` flag is true accepts every thinking type.**
False. Beneath that flag, `thinking.types` has separate `enabled` and `adaptive` entries. Claude Opus 4.8 (`claude-opus-4-8`) reports thinking as supported and `adaptive` as supported, while `types.enabled.supported` is false.

**4. The `effort` capability is also split into finer flags.**
True. It has a top-level `supported` flag plus entries for `low`, `medium`, `high` and `max`.

**5. Claude Opus 4.8 can output 1,000,000 tokens.**
False. Its record shows a 1,000,000-token context window and a 128,000-token maximum output. The same record lists image input, structured outputs and the effort levels `low` and `max` as supported.

**6. Both lines below work in the Python SDK when `caps` is a model's `capabilities` object.**

```python
caps["structured_outputs"]["supported"]
caps.structured_outputs.supported
```

False. Every field is a typed attribute, so the bracket version raises `TypeError`. Only the dotted version returns the flag.